**Data freshness on List User Activity**

List User Activity (`GET /v1/organizations/analytics/users`), the Claude API's per-user analytics endpoint for Claude Enterprise organizations, typically makes data available with a 1-day lag. The exact lag varies by query. Figures that have already appeared may still be revised by a few percent over the following days. When a request asks for a date that is too recent, the endpoint returns an error that names the latest available day.